Anyone checking the licensing terms before adding Claude to GitHub pull request and issue workflows will find the MIT License, with details given in the repository's LICENSE file. That license covers the project at anthropics/claude-code-action, known as Claude Code Action, which executes on the user's own GitHub runner.